Archiving a compromised Claude Enterprise MCP tunnel is permanent, so service returns through a replacement. A cluster or host that could be compromised gets rebuilt or replaced before the new install. The replacement has a new certificate authority (CA) and new tokens, and the connectors are added again with new URLs. The procedure for it is the Helm or Docker Compose setup of a new tunnel.